**Q: A colleague told me I don't have to filter on an ID with `anthropic_organization_user` and can search by email address instead. Is that right?**

Your colleague is right. In the Anthropic Terraform provider (public beta), the `anthropic_organization_user` data source has an optional nested attribute, `find_one_by`, with two optional filters. `email` is a String that filters by user email, and `roles` is a List of String that filters by organization role. The `user_id` argument is optional too. A lookup by email looks like this:

```hcl
data "anthropic_organization_user" "by_email" {
  find_one_by = {
    email = "alex@example.com"
  }
}
```

The User's ID is then available through the data source's read-only `id` attribute, alongside `name`, `email`, `role` and `added_at`.